Confirmed, probable, possible, unlikely, ruled out: these five terms are how Claude signals how sure it is during an incident investigation. Their scope is narrow, since they describe certainty about what caused the incident and are never applied to its severity level. The vocabulary belongs to the finding format of the `incident-investigate` skill, one of the skills in the claude-tag-oncall plugin for Claude Tag.